**Incident review: a contractor kept access after a cleanup job ran**

*What happened.* A nightly Python job in a Claude Console organization used the Claude Admin API, which manages members, workspaces, invites and keys, to remove departing contractors. One removal request failed, and the job never looked at the outcome. A failed removal leaves access in place, so the contractor stayed a member until a role audit found the account. The logs also didn't say which of our two organizations the job had been working in.

*Fix.* The job now logs the organization that its credential belongs to, using the call behind `/v1/organizations/me`, whose JSON response has `id`, `type` (`"organization"`) and `name`. It then confirms the removal by listing members again.

```python
client = anthropic.Anthropic()

organization = client.organization.retrieve()
print(f"organization: {organization.name} ({organization.id})")

user_id = "user_01WxYzAbCdEfGhJkMnPqRsTu"
removed_user = client.organization.users.remove(user_id)
print(f"removed: {removed_user.id}")

remaining = [user.id for user in client.organization.users.list(limit=10)]
if user_id in remaining:
    raise SystemExit(f"{user_id} is still a member")
```

The job sends an `org:admin` access token from `ANTHROPIC_AUTH_TOKEN`, with `ANTHROPIC_API_KEY` unset, because the SDK sends the API key when both are set.

*Follow-up actions.*

- Audit member roles and permissions on a regular schedule.
- Delete pending invites that are no longer needed.
- Archive unused workspaces.
- Give workspaces and API keys meaningful names and descriptions, since a key called "temp" slowed this review.
- Monitor API key usage, audit `expires_at` on each key, and rotate keys periodically.